Tomasz built a morning dashboard of Claude project activity for a logistics company. Two things puzzle him: asking for today's numbers fails with an error, and Monday's totals look slightly different on Thursday than they did on Tuesday.

Both are expected from the Claude API's beta Get Chat Project Usage endpoint, `GET /v1/organizations/analytics/apps/chat/projects`, which serves Claude Enterprise organizations through keys with the `read:analytics` scope. Its data typically arrives with a 1-day lag, and the lag varies by query. When a date is too recent, the error names the latest available day, so Tomasz can read that day from the error and request it instead of guessing. Figures may also be revised by a few percent over the following days. His job should therefore re-fetch recent days for a while rather than storing the first result as final.